**Q: My client expects an empty response after a DELETE. Is that what Claude's Files API sends when a file deletion works?**

No, the response has a JSON body. A successful call to the Claude API's Delete File endpoint (`DELETE /v1/files/{file_id}`, found in the beta API reference) answers with HTTP status 200 and a small object like this one:

```json
{
  "id": "file_011CNha8iCJcU1wXNR6q4V8w",
  "type": "file_deleted"
}
```

Here `id` is the ID of the file that was deleted, and `type` is `"file_deleted"`, the only value it takes for a file deletion. Adjust your client so that it treats status 200 with this body as success.